Domain tools stay out of the core packages of anthropics/commerce-agents, according to the commerce-architecture skill in the commerce-builder plugin for Claude Code. A vertical that builds on the shopping or merchant agent holds everything other than its UI additions in its own code. For adding UI, the route the skill gives is `PresentationExtension`.